**Claude Code printed a Code Mode message saying it "will be on", so I assume it kicks in partway through this session. Right?**

No, it stays off in that session. The message you saw reads:

```text
Code Mode (experimental) will be on after you quit and start Claude Code again the same way. This session uses the ordinary tools.
```

Code Mode is the experimental feature in which Claude writes JavaScript to make several tool calls in one step, and this session isn't using it. Exit Claude Code and launch it again just as you did before, with `CLAUDE_CODE_EXPERIMENTAL_CODE_MODE` set to `1` in your shell or user settings. Afterward, check near the top of the new session for `Code Mode (experimental) is on · this session can be resumed only with Code Mode on`, which confirms that it's active.